When a Claude Code skill or command disappears from what is offered, its file or folder name is worth checking for `<`, `>`, or any hidden, blank-like or direction-changing character. Starting with version 2.1.299 of October 14, 2026, such an item stays unavailable until someone renames it. Putting those characters in a `name:` field has no effect either, because Claude Code's skill and command loading disregards that name.